**Never** is one of the expiration choices for a Developer API key in the Claude Console. It is intended for keys that are kept in a secrets manager and that you rotate yourself. The option isn't always available: when an organization has a maximum expiration policy, the Console doesn't offer **Never**. In that case, the presets (3 hours, 1 day, 7 days, 30 days) and any custom date are limited to the policy's maximum.